**Going from Claude Opus 4.5's 200K window to a 1M-token model means five times as many words, doesn't it?**

Five times the tokens, but fewer than five times the words. A tokenizer is what splits text into tokens, and the current one, introduced with Claude Opus 4.7, packs fewer words into each token than its predecessor.

On the current tokenizer, 1M tokens is roughly 555k words, or 2.5M Unicode characters. Models before Claude Opus 4.7, including Claude Opus 4.5, fit about 750k words per 1M tokens, which is why a 200K window holds roughly 150k words. Compare 150k words with 555k words and the gain is closer to 3.7 times. Use 555k, not 750k, when sizing a 1M window on the current tokenizer.